Having your own redline on hand gives you something to measure Claude's work against. For that reason, a recently negotiated NDA makes a good first trial of Claude on legal work. The counterparty's draft is attached to a chat inside the playbook project (a Claude project storing the team's positions and instructions), and Claude reviews it against that playbook, producing findings that are simple to verify.